Dariela runs a small furniture company in Lisbon. Customers have started telling her that they found a rival shop by asking a chatbot for recommendations, and she has no idea whether those assistants ever mention her own brand.

OpenLens is made for that question. It is listed in the Claude plugin marketplace at claude.com/marketplace/plugins/openlens, and it measures how a brand appears in AI-generated answers, meaning the replies that AI assistants write when people ask them something. Its tagline reads: "Track your brand's visibility across every major AI platform."

To use it, Dariela opens the OpenLens page in the marketplace and selects "Add to Claude". With OpenLens connected to Claude, she can check how visible her furniture brand is in those answers.